**Security tables must match real tool grants in claude-for-legal cookbooks**

A subagent must not be described as having a tool that its YAML does not grant. In the managed-agent cookbooks of `anthropics/claude-for-legal`, that requirement applies in two places: the security table in each cookbook's `README.md`, and the comments in the orchestrator's `agent.yaml`. Both have to agree with the actual grants in the YAML. The repository's root `CLAUDE.md` states that this match is enforced, as one of two cookbook rules, by `scripts/lint-tool-scope.py`.

```bash
python3 scripts/lint-tool-scope.py
```